The bootstrap outage workaround restores Claude Desktop on devices waiting for an unavailable bootstrap server, the HTTPS endpoint that returns per-user configuration. Remove old inference keys and outdated settings from the device profile. Add the server's connection, model list, restrictions, and other settings in the profile's own format, with keys such as `inferenceProvider`. Keep retention periods out, because they can delete sessions irrecoverably. Set `bootstrapEnabled` to `false`, deploy the profile, and have users restart. If the server sends different settings to different groups, use one profile per group. Organizations using the Enterprise Admin Console under HIPAA should wait out the outage instead.